**Short checklist wanted: verifying the CAs and tokens on a Claude Enterprise MCP tunnel**

*What are the stages, in sequence?*

There are four, done in this order:

1. List the certificate authorities (CAs) in use by printing each install's CA fingerprint.
2. Add any other CA that a proxy in your tunnel stack might still serve, such as an old one left by an unfinished replacement.
3. Allow for a CA whose fingerprint you have no record of. If that exception applies, no certificate on the tunnel is revoked.
4. Hand the list to an Owner, who compares it with **Certificates** on the tunnel's page and checks each token.

The first three stages establish which CAs should be there, and the fourth tests the tunnel's page against that expectation.